**I run sales at a small travel agency and we keep our quotes in itinovo. What quoting and setup work could I hand to Claude with the itinovo CRM plugin?**

According to its Claude marketplace listing, the itinovo CRM plugin covers five jobs in that area. You can turn a client's request into a draft quote, and you can follow up the quotes still waiting for an answer. On the supplier side, you can load price lists and confirmations. You can also set up groups and events, and turn old offers into templates. All of this is done in itinovo, the CRM for travel agencies, tour operators and DMCs, by talking to Claude.